**Sending a scanned PDF to the Messages API from a terminal**

To ask Claude Opus 5.6 (`claude-opus-5-6`) for the text of a local PDF, build one user message in the `ant` CLI with two content blocks: a `document` holding the file and a `text` block holding the instruction.

```bash
ant messages create \
  --model claude-opus-5-6 \
  --max-tokens 1024 \
  --message '{role: user, content: [
    {type: document, source: {type: base64, media_type: application/pdf, data: "@./scan.pdf"}},
    {type: text, text: "Extract the text from this scanned document."}
  ]}'
```

The value `"@./scan.pdf"` is a file reference, which makes the CLI read the PDF into the request.